**Does the response clock skip weekends?**

*I set our Safety Case deadline at seven business days from when we first open the file. Correct?*

Both parts need fixing. In Enterprise Frontier Safeguards (beta on Claude Platform), your team has 7 calendar days to respond to a Safety Case, so weekends count. The clock starts at the file's `created_at`, the time in UTC when Anthropic sent the case, rather than when someone on your team opens it. A case with `created_at` of `2026-11-23T18:42:07Z` has a window that runs to November 30.

If there's no valid response in that time, the Safety Case closes and the file's `status.reason.type` is `window_ended`.